**`credentials=` on `anthropic.Anthropic` for an AKS pod (Python)**

The `credentials` argument of `anthropic.Anthropic` in the Anthropic Python SDK accepts a `WorkloadIdentityCredentials` object for federated authentication from an Azure Kubernetes Service (AKS) pod. `fetch_entra_token_via_federation` below is your own function, which must return the Microsoft Entra access token as a string. Messages calls then work as usual.

```python
import os

import anthropic
from anthropic import WorkloadIdentityCredentials

client = anthropic.Anthropic(
    credentials=WorkloadIdentityCredentials(
        identity_token_provider=fetch_entra_token_via_federation,
        federation_rule_id=os.environ["ANTHROPIC_FEDERATION_RULE_ID"],
        organization_id=os.environ["ANTHROPIC_ORGANIZATION_ID"],
        service_account_id=os.environ["ANTHROPIC_SERVICE_ACCOUNT_ID"],
        workspace_id=os.environ.get("ANTHROPIC_WORKSPACE_ID"),
    ),
)

message = client.messages.create(
    model="claude-opus-5-6",
    max_tokens=1024,
    messages=[{"role": "user", "content": "Hello from Azure"}],
)
```